The estimated token count is a beta streaming feature of the Claude API that reports how much Claude has thought so far. A request opts in by sending the beta header `thinking-token-count-2026-05-13`. With the header present, `thinking_delta` events, which are the stream events for a thinking block's content, gain a field named `estimated_tokens`. An app can read that field to drive a progress indicator during long reasoning. Claude Opus 5.6 and Claude Sonnet 5.6 provide estimates with every `display` value, while other models omit them under `"summarized"`.